# Syllabus: A One-Day Study Session on Prompting Claude

This schedule suits a small group that prefers doing to reading. Each participant brings one real use case, such as classifying survey comments or drafting release summaries with Claude.

**Morning: fundamentals by practice.** Anthropic offers two interactive tutorials, and interactive learners may start with them instead of the written prompt engineering guide. Participants pick one:

- The GitHub prompting tutorial, in the repository `anthropics/prompt-eng-interactive-tutorial`, teaches prompt engineering fundamentals through many examples. It was written for Claude 3 models, so Anthropic's "Prompting best practices" page prevails wherever the two differ.
- The Google Sheets prompting tutorial is the lighter-weight version, built as an interactive spreadsheet: https://docs.google.com/spreadsheets/d/19jzLgRruG9kjUQNKtCg1ZjdD6l6weA6qRXG5zLIAhC8.

**Midday: groundwork.** Success criteria are the standards that output must meet for a use case. Every participant writes down criteria for their own case and sketches a way to test outputs against them empirically. Anyone who lacks this foundation reads Anthropic's documentation page "Define success criteria and build evaluations", which gives tips and guidance for the work that comes before prompt engineering.

**Afternoon: a first draft.** Participants who arrived with a prompt keep it as their draft. Those who have none open the prompt generator notebook, which is the metaprompt recipe from the Claude Cookbook (`anthropics/claude-cookbooks`, `misc/metaprompt.ipynb`). Anthropic's link opens it in Google Colab:

https://colab.research.google.com/github/anthropics/claude-cookbooks/blob/main/misc/metaprompt.ipynb

**Close.** Each person leaves with written criteria, a test plan and a draft prompt ready for improvement.